Wei runs a small legal-drafting tool with two kinds of calls to Claude: quick spelling checks that should give up fast, and long contract summaries that deserve patience. His workaround is a watchdog thread that abandons slow calls.

The Anthropic Python SDK has timeouts at two levels, which fit this split. Version 0.3.10, released on 2023-08-16, allowed a default timeout to be set for clients, so one limit is configured when the client is set up. Version 0.6.0, released on 2023-11-08, added support for passing an `httpx.Timeout`, the timeout object of the httpx HTTP library, to a method's timeout argument. On 0.6.0 or newer, Wei sets a short default on the client for the spelling checks and passes a longer `httpx.Timeout` on each summary call. An install between 0.3.10 and 0.5.0 has the client default but predates that `httpx.Timeout` support.